**Q: First time using the Claude API. What can I pay with on a regular account, and where do I go to manage my card?**

Standard Claude API accounts accept major credit cards. To manage your payment methods, open the Claude Console and go to the Billing page at `platform.claude.com/spending/billing`.

That same page is where you buy API credits. The minimum purchase is $5 USD, and all payments are in USD. New accounts don't include free credits, so buying credits there is one way to get started. Invoicing and other payment methods are something enterprise customers can arrange.